Your organization ID, found at `https://claude.ai/admin-settings/organization` (**Organization settings > Organization and access**), is what to send your Anthropic account team when you want claude.ai to reach private Model Context Protocol (MCP) servers. No other path exists: even a Primary Owner cannot flip this on, since Anthropic does it one organization at a time. Confirm beforehand that you are on the Claude Enterprise plan, and bear in mind that some compliance configurations make an organization ineligible. The feature you are asking for is MCP tunnels.